On a community theater's laptop sits a text file of rehearsal notes, and a volunteer writing a small Go helper wants the shortest working way to get it to Claude.

The Files API, part of the Claude API, accepts a file upload and returns an ID for use in message requests. With the Claude API Go SDK, a basic upload takes three steps: open the file with `os.Open`, defer its `Close`, and call `client.Files.Upload` with the file wrapped in `anthropic.File`, which supplies the filename and content type.

```go
f, _ := os.Open("./upload_me.txt")
defer f.Close()

meta, err := client.Files.Upload(ctx, anthropic.FileUploadParams{
    File: anthropic.File(f, "upload_me.txt", "text/plain"),
})
```

The volunteer swaps in the notes file's name. No beta header is involved, since the Files API has left beta; SDK version 1.65.0 or later is required.